Several authentication options exist for PHP applications that call the Claude API through the Anthropic PHP SDK, and Workload Identity Federation is one of them. A developer who instead holds an organization-scoped key, whether a personal key or a service account key, has one more thing to supply: the ID of the workspace. That ID travels in the request header named `anthropic-workspace-id`.